**The unattended time limit counts disconnected time only**

The unattended time limit on a Claude Desktop SSH host, which Linux hosts set with `unattendedLimitMinutes` for Claude Desktop 6.6395.0 or later, measures how long no Claude Desktop has been connected to the remote server. While the app stays connected, the count doesn't run, even if nobody is at the device. Every reconnection, such as the device waking from sleep, starts the count over, so the limit ends Claude Code engines only after one unbroken stretch of disconnection.